Simple lookups in a public-library catalog bot run on Claude Haiku 5.5 with reasoning turned off. The bot also trims old search results, so the developer added the option that discards stale reasoning. Now every lookup returns 400.

The two settings conflict. Claude Haiku 5.5 accepts this at effort `high` or below:

```
thinking: {"type": "disabled"}
```

The option added was `block_binding`, a preserved-thinking setting on the Claude API that works only with `thinking: {"type": "adaptive"}`. Sending it with disabled thinking is a 400. That leaves no `drop_block` mode, the mode that drops thinking blocks which fail the prefix check, the test that earlier conversation content is unchanged.

The developer removes `block_binding` from those requests and handles the trimming one of two ways: keep the history append-only, or strip the thinking blocks from the edited turn onward.